**FSIG and the Security IG**

The Financial Services Interest Group (FSIG) of the Model Context Protocol (MCP) community does not handle general security threat modeling. Attack-surface analysis across MCP as a whole belongs to the Security IG (Interest Group). FSIG's part is to provide financial-sector requirements and incident review use cases to the Security IG as input, and to draw on the threat models that the Security IG produces.